Saga — Project Tracker for AI Agents maintains an activity log in which every mutation, meaning every change to the tracked data, is recorded automatically. The plugin, which is listed in the Claude marketplace, also has an import/export feature. A full project can be exported and imported as JSON, and the listing gives backup and migration as the uses for this.